**When a standalone Claude chat recalls something from a project**

A user may notice Claude, in an ordinary chat outside any project, referring to something it remembered from work inside a project. This can happen when two conditions hold: the user's memory is turned on, and the project's "Use account memory" setting hasn't been switched off. The information itself was saved to that project's own memory when it was created, since memory formed during project work goes to the project.